**`CompletableFuture<BatchListPageAsync>` in the Anthropic Java SDK**

`CompletableFuture<BatchListPageAsync>` is the return type of `client.async().messages().batches().list()`, the asynchronous way to list Claude API message batches in the Anthropic Java SDK. Once the future yields its page, `autoPager()` on that page returns an `AsyncStreamResponse`, and `subscribe` registers the code that receives each item.

```java
CompletableFuture<BatchListPageAsync> pageFuture = client.async().messages().batches().list();

pageFuture.thenAccept(page -> page.autoPager().subscribe(batch -> {
    IO.println(batch);
}));
```

Before JDK 25, write `System.out.println` in place of `IO.println`.